`plugin_ids` is the field that sets a Bundle's Plugins in a Claude Tag Update Bundle Plugins request, sent to `POST /v1/organizations/claude_tag/bundles/{bundle_id}/plugins` in Anthropic's beta organization API. Its value has three possible effects. A list replaces the Bundle's whole list of Plugins. Null or an empty list clears the list. Omitting `plugin_ids` from the request changes nothing.